Inside her customer help app, Lucía keeps a hand-written routine that sends a request somewhere else when the first attempt does not work out. All of that logic lives in the app itself. She uses ClaudeForFoundationModels 0.1.4 and would like to know whether the package offers a way to have this handled on the server.

The feature to look at is server-side fallbacks, that is, fallbacks carried out on the server side and not in the app's own code. ClaudeForFoundationModels, in the anthropics/ClaudeForFoundationModels repository, added them in version 0.2.0, released on 2026-09-09, so Lucía's first step is upgrading from 0.1.4. That release also carried a breaking change for her to account for: it adopted Xcode 27 beta 5 and began replaying assistant turns as the API sent them.